A product manager is launching a signup page where new users pay nothing at first and then roll into a paid plan unless they cancel. The billing terms sit in small text near the bottom, and she wants to know whether that is enough.

This pattern is covered by the marketing-claims-review skill in the product-legal plugin of Anthropic's claude-for-legal repository. The skill groups free trial, auto-renewal and negative option offers together as one fact pattern that sits inside an additional disclosure regime. For these offers, it tells Claude to research the current conspicuousness and consent requirements for auto-conversion terms, meaning the terms under which the offer converts automatically.

She can paste the page's text into the review:

```
/product-legal:marketing-claims-review
[paste landing page copy]
```

Claude is told to verify that the requirements it finds are current, because these regimes are updated frequently.